**The Linked billing test: link check, bill check, publish**

The Linked billing test runs against a test customer, a second Claude organization that the operator owns. Linked billing is a beta feature of Claude Platform OAuth. Both checks take place in the Claude Console. The first confirms that the test customer is linked. The second confirms the bill, and it needs the Console because a billed Claude API request that succeeds returns a normal response with no indication of who paid. After the test works, the operator publishes the app so that customers can link it.